**Summary length or full length: re-sent thinking blocks in Claude conversations**

*When I pass a thinking block back to the Claude API on the next turn, I only hold a short summary. So I pay input for just those few lines, correct?*

No. If that block stays in Claude's context, it counts as input at the length of the complete thinking behind it. A brief summary of 3,000 tokens of reasoning is billed as 3,000 input tokens.

The condition matters, though. Whether blocks from earlier turns are kept depends on the model, so check the behavior of the one you call before you estimate multi-turn costs. Any block that the API strips or drops is not billed at all.